**Q: I'm new to the Claude Tag endpoints. The URL for updating a bundle's plugins has a `{bundle_id}` slot. Do I put the plugin's ID there, or the bundle's name?**

Neither. In the Claude API's beta Update Bundle Plugins endpoint for Claude Tag, the `bundle_id` path parameter takes the Bundle's identifier, a string that starts with `capp_`. A filled-in request path looks like this:

```
POST /v1/organizations/claude_tag/bundles/capp_011CZkZjLP1cWxj5EtMmdgbq/plugins
```

Plugin identifiers have a different prefix, `plugin_`, and they go in the `plugin_ids` array of the request body. The prefixes make a quick check: a `capp_` value names the Bundle being updated and belongs in the URL, while a `plugin_` value names a Plugin for that Bundle to hold.